A key cell line has been lost to contamination, and a research fellow working largely alone is unsure whether to rethink everything or carry on. Skill 9, the Meta-Framework of the scientific-problem-selection skill in Anthropic's bio-research plugin, gives advice for personal reflection that matches a planning output to each occasion.

After a setback like this one, he consults the Adversity Playbook (Skill 6), which catalogs anticipated crises and upgrade strategies for each. If he is stuck, he uses Problem Inversion (Skill 7), a toolkit of three inversion strategies prepared in advance for likely obstacles. Two other occasions come from the calendar. Each quarter he reviews the Decision Tree (Skill 5) and updates milestones. Once a year he does a full workflow review and considers new projects.